`ZoomVideo.checkSystemRequirements()` is the Zoom Video SDK for Web method that checks browser compatibility before init. Its result has `audio`, `video` and `screen` values. A companion method, `ZoomVideo.checkFeatureRequirements()`, reports feature support through `supportFeatures` and `unSupportFeatures`.

```javascript
// Check browser compatibility before init
const compatibility = ZoomVideo.checkSystemRequirements();
console.log('Audio:', compatibility.audio);
console.log('Video:', compatibility.video);
console.log('Screen:', compatibility.screen);

// Check feature support
const features = ZoomVideo.checkFeatureRequirements();
console.log('Supported:', features.supportFeatures);
console.log('Unsupported:', features.unSupportFeatures);
```